**Claude Code can't fetch any web page at all today. Where do I start?**

Run `/status` in a terminal or VS Code session and read two lines: `Organization configuration` and `Organization policy`.

If `Organization configuration` lists `HIPAA`, the WebFetch tool, which Claude uses to look things up on web pages, is off.

If `Organization policy` says that the policy failed to load and names web fetch, apply whatever fix the line suggests. There's no need to restart in this case: as soon as a policy that permits WebFetch loads, the tool is usable again.

When neither line explains it, check your settings files and environment variables next for something that disables WebFetch.